Before building any tooling, Lucía wants to try editing a bot identity from her terminal with one command. The Claude API's Update Service Account endpoint takes a JSON body and a bearer token:

```bash
curl https://api.anthropic.com/v1/organizations/service_accounts/$SERVICE_ACCOUNT_ID \
    -H 'Content-Type: application/json' \
    -H 'anthropic-version: 2026-10-21' \
    -H "Authorization: Bearer $ANTHROPIC_API_KEY" \
    -d '{}'
```

`$SERVICE_ACCOUNT_ID` holds the ID of the service account to update. Despite its name, the variable `$ANTHROPIC_API_KEY` must contain an OAuth access token with the `org:admin` scope, from `ant auth login --scope org:admin` or a workload identity federation rule. An Admin API key is not accepted.

The empty body `{}` omits both optional fields, so the description and role stay unchanged. To make an edit, Lucía adds `description` or `organization_role`, for example `-d '{"description": "Staging deploys"}'`.